An integration engineer has been asked to link a plant's quality system to Claude, and his first instinct is to open the vendor's API docs and start coding. The `custom-connector` skill in Anthropic's Claude for Manufacturing plugin would check other routes first. Its access ladder ranks seven ways to reach a system, from an existing vendor MCP server (a ready-made connector) at Tier 1 down to a scheduled export at Tier 7. Claude is told to work down it in order, stop at the highest rung that works, tell the customer what they gave up by not being one rung higher, and never skip a rung without saying why. A custom wrapper is Tier 3, so Tiers 1 and 2 come first. The skill warns that "we built a custom API wrapper" is the wrong answer when a vendor MCP existed and nobody looked.